**An mcpdo load run occupies its connection**

`mcpdo tools/call --load` counts as a single call on its connection, and an mcpdo connection in the MCP Inspector handles one call at a time. Any later command sent to that same connection, `tools/list` for example, begins only once the load run has ended. The wait does not extend to other connections, nor to a `logging/tail` or `resources/subscribe` stream that was already running.